Prompt caching on the Claude API reads a request in a fixed sequence: tools first, the system prompt second, messages last. Matching is byte-exact along that prefix, so the first differing byte invalidates everything that follows it. Position therefore determines the damage. A value that differs on every call, such as a timestamp or a queue position, sitting ahead of the stable prefix (the part that never changes) leaves nothing after it to match, and each request becomes a full cache write.